# Worked example: tracing plugin and connector names through Claude Code telemetry

A company runs Claude Desktop on third-party (3P), version 20.24353.0, with non-essential telemetry on. That category is product-usage analytics, free of prompt and response content, and it includes Claude Code's usage telemetry. An engineer opens a Code session with the items below.

| Item | What Claude Code sends |
|---|---|
| Plugin `release-helper` from the `org-plugins/` directory | The plugin's name, with `inline` as the marketplace |
| A plugin from a marketplace in `allowedPluginMarketplaces` | The plugin's name, again with `inline` |
| Marketplace `team-tools`, added by the engineer | Its name |
| A marketplace in the project's Claude Code settings | Its name |
| A marketplace in the device's Claude Code managed settings | Its name |
| A skill and a slash command | Their names |
| Internal connector `build-tracker` | Hashes of its name, its address, and each tool's name |

Names of user-added and project-listed marketplaces are sent in Code sessions, while the managed-settings case has no such limit.

The connector row has three qualifications. First, anyone who guesses `build-tracker` or its address can check the guess against the hash. Second, if the engineer runs a slash command that `build-tracker` provides, Claude Code can send the names without hashing, as it can for a connector that Anthropic lists publicly. Third, in the Claude tab, connector and tool names are hashed only on Claude Desktop 18.19841.1 or later, which this device satisfies.

Setting the managed-configuration key `disableNonessentialTelemetry` to `true` turns the category off.